Two teams at a game studio both named their plugin `code-review-helper`. When Aiko uploads the second one, the request is refused, and she wants to find out which existing plugin got there first.

In the Plugins API, a Plugin's `name` comes from its manifest, `.claude-plugin/plugin.json`, and must be unique within its marketplace. When the marketplace already holds the name, Create Plugin (`POST /v1/organizations/plugins`) returns HTTP 409 with `error_code` `plugin_name_taken`. The ID of the Plugin holding the name is in `details.plugin_id`, which answers Aiko's question. That field can be absent, however, so any script she writes must check for it before using it. Another 409 code, `skill_name_taken`, also exists, so she should confirm the code first.

The Plugins API is limited to Claude Enterprise organizations. It excludes Claude Platform (Claude Console) organizations and those with HIPAA readiness enabled.